# Working in the Open with Claude Tag

Claude Tag is the way people work with Claude in Slack: someone tags Claude in, and Claude carries out the task in a thread. It is most useful when that work sits where the team can see it, steer it and build on it, and several habits follow from this.

**Visibility.** Assume that every member of the channel can read the thread. That includes the checklist and the results as well as the original request. Anything personal belongs in a DM instead.

**Written knowledge.** What a team writes down becomes context that Claude can use. Decisions, conventions and postmortems all count. Claude cannot see knowledge that lives in DMs or that was only said aloud, so a convention agreed in conversation helps Claude only after someone writes it down.

**Shared control.** A thread does not belong only to the person who started it. Work moves when teammates reply: one redirects the approach, another adds a detail that the requester didn't know, and a third picks up the result and continues with it. For the same reason, a first draft posted in the thread is more useful than a polished version delivered in a DM.

**Broad access.** Connections are the tools that an admin has linked for a particular channel, such as GitHub or Drive. The more connections a channel has, the more sources Claude can join together, and the more useful its results are. Connections are scoped to the agent's identity, so granting them to a channel does not expose anyone's personal data.